`slack_workspace` is a nested block that the `anthropic_beta_claude_tag_slack_channel` resource, part of the Anthropic Terraform provider and representing a Slack channel set up for Claude Tag, documents under `sources.guest_policy`, `sources.instructions` and `sources.model`. It holds `slack_workspace_id`, a read-only string containing the workspace's identifier. Values of this identifier start with `slws_`.

```text
sources.guest_policy.slack_workspace.slack_workspace_id
sources.instructions.slack_workspace.slack_workspace_id
sources.model.slack_workspace.slack_workspace_id
```